**Q: Claude Code plugins can come from npm, so I figured I could publish the whole marketplace as an npm package too and list it in settings. Does that work?**

No. An individual plugin entry can use an `npm` plugin source, but a marketplace source, which tells Claude Code where to fetch `marketplace.json`, is a separate thing. The `npm` marketplace source type has a `package` field, yet in `extraKnownMarketplaces` it fails to load with `NPM marketplace sources not yet implemented`. `claude plugin marketplace add` doesn't produce one either.

Administrators should know it's inert in policy as well. In `strictKnownMarketplaces` and `blockedMarketplaces`, an `npm` source parses but matches nothing, since nothing registers an `npm` marketplace. Use a type that loads, such as `github`, `git`, or `url`.